Running pyvar's 50 portfolio-analytics functions against the live pyvar.com API is the job of one skill distributed through the Claude marketplace. It is the only component that its plugin's listing shows as included. That skill is called `pyvar-portfolio-analytics`, and the plugin that contains it carries the matching title Pyvar Portfolio Analytics.